`enable_memory` is the setting controlled by the last interview question of `/scaffold-commerce-agent`, a command in the commerce-builder plugin for anthropics/commerce-agents, and it defaults to on. Two related settings, `memory_retention_days` and `memory_blocked_patterns`, keep their defaults unless the user names values for them. Both belong to `BaseAgentConfig`, which is defined in:

```
commerce-common/commerce_common/config.py
```